**Gateway's already registered in Claude Tag. Quickest way to add it to a bundle?**

Use its row in the **Gateways** table on the **Federated agent access** page. Click **Add to bundle**, which reads **Add to another bundle** when the gateway is already in one. The dialog opens directly at the bundle step.

Typing the address into **Connect a gateway** a second time gets you to the same step, at a cost. Unless you skip it, the connection check (the console's test that your gateway verifies each token belongs to your organization) runs again first. That run counts toward the check limit, and it leaves the stored **Passed** or **Skipped** result unchanged.